Sixty seconds of run time and 8000 characters of output are all a single shell command gets in Anthropic's orchestration mode example (Python SDK, Claude API, `claude-opus-5-6`). Standard output and standard error are captured together before the length check, which protects the model's context window from a command that prints without end. Nothing is sandboxed, so a command can do anything the process that started the program can do. The two constants are `BASH_TIMEOUT_SECONDS` and `TOOL_RESULT_MAX_CHARS`.

```python
output = (proc.stdout + proc.stderr).strip() or "(no output)"
if len(output) > TOOL_RESULT_MAX_CHARS:
    output = (
        output[:TOOL_RESULT_MAX_CHARS]
        + f"\n(truncated at {TOOL_RESULT_MAX_CHARS} chars)"
    )
```